# Case study: three organizations attach a customer-managed key

Attaching a customer-managed encryption key (CMEK) can switch on Access Transparency, the feature that logs each view of covered content by an Anthropic employee. The scope depends on the first of three cases that fits. Each organization below turned on the Compliance API and confirmed its Access Transparency approval beforehand, because Anthropic can refuse to attach a key without both.

**Organization A offers Enterprise Frontier Safeguards to its own customers** and carries their traffic. This case is checked first, so it applies even if a later one would also fit. The key doesn't turn on Access Transparency for all of A. It turns on one workspace at a time.

**Organization B builds on Claude Platform** and attaches a key to its production workspace. Access Transparency turns on for that workspace only, and attaching the key does nothing for B's staging workspace. The result is the same on Claude Platform on AWS and on Claude Models on Google Cloud (Anthropic managed).

**Organization C uses Claude Enterprise.** Access Transparency turns on for the whole organization, although content in claude.ai stays outside its coverage.

Now suppose B and C share a parent organization with a fourth organization, D. The keys that B and C attached don't turn on Access Transparency for D, because attachment never reaches other organizations under the same parent.

If D already has a key attached, that doesn't settle the question either. Access Transparency might not be on for D, and D's Anthropic account representative can check.